**Q: I put `name: audit` in `agents/review/security.md` and expected my plugin's agent to be called just `audit`. Why isn't it?**

In a Claude Code plugin, the frontmatter `name` doesn't set the agent's whole identifier. An agent in a subfolder of `agents/` gets a scoped name made of colon-separated parts: the plugin, then each subfolder, then the file name. The `name` field swaps out only that final file-name part.

With a plugin called `my-plugin` and this frontmatter in `agents/review/security.md`:

```markdown
---
name: audit
---
```

the agent loads as `my-plugin:review:audit`. Without the field it would be `my-plugin:review:security`. The `my-plugin` prefix and the `review` segment remain in both cases.